# A conversation about repeatable evaluations on the Claude API

Two engineers were deciding what to record alongside a monthly evaluation run.

"We log `claude-haiku-4-5` as the model," Ines said. "Is that enough to know we tested the same thing in March and in June?"

Tomas said it was not. "That string is an alias. The Claude 4.5 models have these short names on the Claude API, and each one points at the most recent dated snapshot of its minor version. The pinning guarantee, that the underlying model stays constant for the lifetime of an ID, covers model IDs and leaves aliases out. Send and log `claude-haiku-4-5-20251001`."

"Suppose Anthropic improves the model. Does that ID get the improvement?"

"No. Anthropic doesn't update the weights or the configuration of an existing model ID. An updated version arrives under a new ID."

Ines asked whether a pinned ID meant the behavior could never drift between runs.

"The weights are fixed, but the serving infrastructure isn't," Tomas said. "That means parts such as the request router, the safety classifiers and the sampling logic. They can change over time, and now and then an update produces a minor difference you can observe with the same ID and the same weights. If a previously stable ID starts acting differently, an infrastructure update is the likeliest cause."

"And we can keep running this baseline indefinitely?"

"The guarantee lasts for the lifetime of the ID. Each model ID has its own deprecation and retirement schedule, whether it's dated like this one or dateless like `claude-sonnet-4-6`. We run both models, so we need to follow two schedules."